A Go application may want to say explicitly which OpenTelemetry tracer provider an Anthropic client uses for its spans. The Anthropic Go SDK accepts that choice at construction time, as one of the options given to `anthropic.NewClient`. Build the provider first, then pass it in with the option named `option.WithTracerProvider`.

```go
provider := sdktrace.NewTracerProvider(sdktrace.WithSyncer(exporter))
client := anthropic.NewClient(option.WithTracerProvider(provider))
```